**Q: What kicks off a Zoom RTMS connection? Where do I get the address to connect to?**

A webhook starts it. The RTMS connection reference in the partner-built Zoom Plugin for Claude (in Anthropic's knowledge-work-plugins repository) begins the flow when your app receives a `meeting.rtms_started`, `webinar.rtms_started` or `session.rtms_started` webhook. RTMS is the Zoom WebSocket protocol that delivers media data to your app.

From that webhook payload, your app extracts three things: `server_urls`, the stream ID, and either `meeting_uuid` or `session_id`. It then generates an HMAC-SHA256 signature using the `meeting_uuid` or `session_id`, and connects to the signaling WebSocket, the socket where the first handshake takes place. The media WebSockets come later in the flow, after the signaling handshake returns their URL.